**Q: I'm new to this. Our issuer is called "github-actions", so do I put that name in the URL when I fetch it from the Claude API?**

The URL takes the issuer's ID, not its name. Federation issuers, the external OIDC identity providers registered for an organization, have IDs of the form `fdis_...`, such as `fdis_01SDCCSbTxrXDpWc1phhtcfK`. The Get Federation Issuer endpoint receives that value as the `federation_issuer_id` path parameter, a string:

```
GET /v1/organizations/federation_issuers/fdis_01SDCCSbTxrXDpWc1phhtcfK
```

In the returned object, the ID appears in the `id` field while a label like `github-actions` appears separately in `name`. The call needs an OAuth access token with the `org:admin` scope; Admin API keys are not accepted.